Picture an internal tool that lets engineers switch between Claude Sonnet 5.6, Claude Opus 5.6 and Claude Haiku 5.5, and that should show what the selected model supports. The tool does not have to carry its own fixed table of those details, because limits and capabilities can be requested programmatically while it runs. The Claude API feature that answers this kind of query is the Models API, and the reference for its list endpoint is at https://platform.claude.com/docs/en/api/models/list.